Keeping a campaign's inputs and outputs together means its folder is complete from day one. In Claude Cowork, this happens when files like strategy-notes.docx, brief-template.docx, and brand-guidelines-2026.pdf sit in one folder on the computer and Claude is granted access through the Claude desktop app. Claude draws its context from those files and writes the finished brief and kickoff deck beside them. The folder used this way is called the working folder.